**Our IdP has no discovery document, so I set `authorizationUrl` and `tokenUrl` by hand for an MCP server in Claude Desktop on 3P. How do I get the app to ask for a refresh token?**

Turn `oauth.appendOfflineAccess` On in that `managedMcpServers` entry, if your provider accepts the `offline_access` scope. That scope is the request for a refresh token. Browser sign-in normally adds it when the identity provider lists it in `scopes_supported`, but with `authorizationUrl` and `tokenUrl` the app reads no such list. On adds the scope even when it isn't listed.

Set `scope` as well. If neither `scope` nor the MCP server names a scope, the app adds nothing. For Google, leave the setting unset.

```json
{
  "oauth": {
    "clientId": "<client-id>",
    "authorizationUrl": "https://idp.example.com/authorize",
    "tokenUrl": "https://idp.example.com/token",
    "scope": "<api-scope>",
    "appendOfflineAccess": true
  }
}
```